**Q: Does the chief of staff agent's `strategic-brief` end with one recommendation, or do I get other choices too?**

You get both a recommendation and alternatives. The `strategic-brief` slash command, from the Claude Agent SDK chief of staff example in Anthropic's claude-cookbooks repository, closes the brief with two parts:

```markdown
## Strategic Recommendation
- Recommended action plan
- Success metrics
- Timeline and milestones
- Risk mitigation strategies

## Alternative Options
- At least 2 alternative approaches
- Pros/cons of each
```

Under Strategic Recommendation, Claude is asked for an action plan, the metrics that measure success, a timeline with milestones, and strategies for mitigating risk. Alternative Options then has to offer a minimum of two other approaches, and each one comes with its pros and cons.